**Am I right that the `/comps` spreadsheet shows the same summary statistics for operating metrics and for multiples?**

That's right. In the comparable company analysis built by the `/comps` command in anthropics/financial-services, the Operating Statistics section and the Valuation Multiples section both carry five statistics for each metric: Maximum, 75th percentile, Median, 25th percentile and Minimum. The output template computes them with Excel formulas, shown in shorthand beneath the company rows:

| Row | Template entry |
|---|---|
| Maximum | `=MAX` |
| 75th % | `=QUART` |
| Median | `=MEDIAN` |
| 25th % | `=QUART` |
| Minimum | `=MIN` |

The two percentile rows use a quartile formula, which the template abbreviates as `=QUART`.